**Recommendations that change no code**

Some modernization recommendations leave the code untouched, which means no build command follows from them, yet the analysis keeps its use. A team moving a system unchanged can learn what has to come along from `map`, `harden` and the `preflight` build check. A team buying or adopting a product can run `extract-rules`, which converts the old system's behavior into acceptance criteria for judging the replacement. The code-modernization plugin's modernize-assess command calls the first case Rehost and the second Replace.